# Worked example: building and testing a design Skill with Claude

A person makes presentations, dashboards and reports with Claude and finds them functional but generic. They decide to build a Skill, a reusable package of instructions and reference files.

**The request.** In a conversation, they tell Claude what the Skill should do. It should activate whenever they ask for presentations, spreadsheets, HTML artifacts, PDFs or anything visual. For process, Claude should produce a functional version first and then elevate it, questioning typography, color, layout and spacing along the way. For standards, it should draw from Stripe, Linear, Apple, Bauhaus and Swiss design. They also list the five reference files that they want, and state that only the polished result should appear unless they ask for the design thinking.

**The result.** Claude creates `design-elevation/SKILL.md` along with:

- `DESIGN_INTERROGATION.md`, the questions Claude runs before delivering a design
- `TECHNIQUE_CATALOG.md`, with 400+ visual techniques grouped by what they achieve
- `REFERENCE_LIBRARY.md`, a set of design exemplars
- `ELEVATION_PROTOCOL.md`, a systematic process in 8 phases
- `DESIGN_PHILOSOPHY.md`, on balancing expertise with restraint

**The test.** With the folder added to their skills directory, they ask explicitly for both stages, because the Skill would otherwise show only the final output:

> Let's test this skill. Create a quarterly performance dashboard. Use the design elevation process and show me both the initial functional version and the elevated result so I can see the difference.

Comparing the two dashboards shows what the Skill changed. The same Skill also evaluates and enhances existing work, with Claude recreating an output by applying the Skill's techniques.